**Is one specific code execution version mandatory for Skills?**

No single version is mandatory. A developer who sees `code_execution_20260521` in an Agent Skills example for the Claude Messages API might assume that Skills are bound to it, but the requirement is only that a current code execution tool version is enabled. One condition applies when switching: the request has to carry the tool `type` that the code execution tool documentation page lists for the chosen version. One such alternative, shown in Python, is `code_execution_20250825`:

```python
tools=[{"type": "code_execution_20250825", "name": "code_execution"}]
```